**What do I get back from creating an agent in Claude Managed Agents with Ruby, and what should I hang on to?**

You get a reusable, versioned agent object. Keep `agent.id` and `agent.version`, because those are the values a session later uses to reference it. The call takes `name:`, `model:` (a Symbol here), `system_:` and `tools:`. The trailing underscore on `system_:` is deliberate, since it avoids shadowing `Kernel#system`.

```ruby
agent = client.beta.agents.create(
  name: "Repo Reviewer",
  model: :"claude-opus-5-6",
  system_: "You review Ruby code.",
  tools: [{
    type: "agent_toolset_20260401",
    configs: [
      {name: "web_fetch", enabled: false},
      {name: "web_search", enabled: false}
    ]
  }]
)
puts agent.id, agent.version
```

Create the agent once during setup and reuse the stored ID for every session.